**Q: The API that my MCP server calls needs a key. It's only an internal tool, so can I paste the key into `server.py` or tack it onto the URL?**

Neither place is safe. Keep the key in an environment variable, a value set outside the code, and have the MCP server read it from there. A key can leak from three places: committed code, a URL or a log.

For a Python server that calls a room booking API, that means the key stays out of the `server.py` you commit and out of the URLs your tools request. Leave it out of any `logger.info()` messages that you write while debugging as well.